A prompt caching breakpoint set midway through a batch of computer actions (several `tool_use` calls that Claude makes in one turn) doesn't apply at that exact block. Whichever `tool_use` or `tool_result` block in the batch carries it, the effect comes at the batch's end. Caching the definition of the computer use toolset is handled in `tools`, at the level of the whole entry, as in `{"type": "computer_toolset_20260801", "cache_control": {"type": "ephemeral"}}`. The entry-only parameter doing that work is `cache_control`.